Suppose `claude.exe` from the Claude Code native install exists on a Windows computer, yet PowerShell can't run `claude`. The question is whether the folder holding it appears among the directories in PATH. An empty result from the check below tells you to add that folder to the User PATH, while a line like `C:\Users\you\.local\bin` tells you that it is listed already. The check combines `-split ';'` with `Select-String`:

```powershell
$env:PATH -split ';' | Select-String '\.local\\bin'
```